Before a Claude Managed Agents (beta) session can authenticate to a Model Context Protocol (MCP) server, a credential for that server has to be added to a vault, the registered collection of credentials that the session references by ID. The agent definition itself carries no tokens. When adding the credential, a developer uses one of two credential types: `mcp_oauth` or `static_bearer`.